Copying a logging snippet from a Python colleague, a Java developer at a car-rental company finds that `response.usage.cache_read_input_tokens` is not how her code reaches the count of reused tokens. The company's branch tools also run on C#, Go and PHP, so others will ask the same question.

The value is the number of tokens served from the prompt cache on a Claude API request, and these Claude SDKs expose it in camel or Pascal case:

| Language | Access |
|---|---|
| Java | `.usage().cacheReadInputTokens()` |
| C# | `resp.Usage.CacheReadInputTokens` |
| Go | `resp.Usage.CacheReadInputTokens` |
| PHP | `$message->usage->cacheReadInputTokens` |

The snake-case form she copied belongs to Python, TypeScript, Ruby and Rust. Whatever the language, a second identical request should show a value above zero when prompt caching is working.